Problem Solvers is a page on Anthropic's site, at claude.com/problem-solvers, that presents unscripted conversations between founders who build on Claude and the Anthropic engineers deeply embedded in their work. Six companies are featured through their leaders: Michael Truell of Cursor, Max Junestrand of Legora, Anton Osika of Lovable, Michele Catasta of Replit, Scott Wu of Cognition and Kay Zhu of Genspark.